**Eval runner for a Claude app: is saving the output text per case enough?**

It isn't. Record three more fields for every case: `model`, `usage` and `stop_reason`. Without them, the eval report can't derive what the run cost, and it can't flag truncation, meaning outputs that were cut off before they finished. The text alone gives the report neither.

Before writing the runner (the script that sends each input through your app), confirm that the app's entry point actually exposes these three values. A streaming proxy or wrapper may not surface them, and in that case a small additive change to its final event lets the runner capture them.